Security-audit integrations for a Claude Enterprise organization have a scope that reads across several APIs and changes nothing. A key holding it can call all Plugins API `GET` endpoints, download plugin archives, and use the read endpoints of User management and the Compliance API. That scope alone does not let the key validate a marketplace or perform a write. Its name is `read:org_audit`.